**File transfers for Claude connectors**

File transfers are a feature that separates the two kinds of Claude connector. Where available, they work for a directory connector (an MCP server listed in Anthropic's directory after review), and only when its listing meets the file transfer requirements. Being in the directory is therefore not enough by itself. Custom connectors, which a user or organization Owner adds by URL, have no access to file transfers.